The Constant Contact app is an email campaign app listed in the Claude marketplace at claude.com/marketplace/plugins/constant-contact. Its tagline reads "Chat.Preview.Send." According to the listing, the app takes a user from an email idea to a polished campaign that is ready to send.